**Decision guide: does Claude Desktop on Linux need virtualization?**

This guide covers Claude Cowork and Unified Claude in Claude Desktop on Linux (beta). Cowork handles complex, multi-step tasks and is included in all paid plans: Pro, Max, Ultra, Team and Enterprise. Unified Claude is the new Claude experience, in which the message box shows no "Chat" and "Cowork" options and what Cowork does is available from any conversation.

**First, does the machine have enough resources?** Before Cowork or Unified Claude can start, the computer needs roughly 25 GB of free disk for the workspace image and 8 GB of RAM or more. A running workspace occupies 4 GB.

**Second, should Claude run commands on this computer?**

- *No.* Unified Claude runs tasks in the cloud, so virtualization isn't mandatory and you can skip it.
- *Yes.* Running commands on your computer is the one thing that virtualization is needed for. Set up all three parts: hardware virtualization (KVM), your user's membership in the KVM group, and QEMU plus its supporting packages.

**Third, if local commands are wanted, which install method saves work?**

- *The apt repository.* Installing with `sudo apt install claude-desktop` brings QEMU and the supporting packages along automatically. Updates then arrive with the system's regular package updates.
- *The .deb download.* You install QEMU and the supporting packages yourself, and the download doesn't opt you into regular package updates.

Anthropic highly recommends apt and offers the .deb file for cases where apt installation isn't possible.